An event-ticketing agent on Google Cloud is moving from Claude Sonnet 5 to Claude Sonnet 5.5. It always compels a seat-lookup call, reuses stored reasoning across customer chats, operates a venue's booking screen and consults Claude Opus 4.8 for second opinions. The team has already fixed its rejected `thinking: {type: "disabled"}` setting.

Four more breaking changes in Claude Sonnet 5.5 remain:

- Forced `tool_choice`, which obliges a tool call, returns a 400.
- Thinking blocks are tied to the model and the conversation, so they shouldn't be reused across chats.
- Computer use on the Claude API and Google Cloud needs the `computer_toolset_20260801` toolset.
- The advisor tool, which lets the working model consult another model, rejects Claude Opus 4.8, Claude Opus 4.7 and Claude Sonnet 5 as advisors, so the second opinions need a different advisor model.